After ten minutes of clicking around, a developer at a print-on-demand shop concludes that her recurring order-review agent can't have a memory store. The agent's environment is self-hosted, and the Console page for setting up the recurring job shows no such choice.

The limit lies in the form. In Claude Managed Agents, a scheduled deployment (an agent run on a recurring cron schedule) that targets a self-hosted environment can attach `memory_store` resources. The Console deployment form simply doesn't offer memory stores for self-hosted environments, so they must be attached through the API or the SDK. Deployments are created with `POST https://api.anthropic.com/v1/deployments` over HTTP or with `client.beta.deployments.create` in Python.

Two conditions apply. Memory stores on a self-hosted environment require an SDK worker, and deployments require the `managed-agents-2026-04-01` beta header, which the SDK sets automatically for `client.beta.deployments.*` calls.